# Pre-Launch Checklist for a Service That Calls Agent Skills

Work through these items before shipping a Messages API integration that uses Agent Skills, the folders of instructions, scripts and resources that extend Claude.

**1. Credentials are in place.** They can belong to the Claude API or to a cloud platform that offers Skills.

**2. The code execution tool is in every Skills request.** It belongs in the `tools` array and is the second of the two prerequisites:

```json
{"type": "code_execution_20250825", "name": "code_execution"}
```

**3. The model is supported.** Agent Skills through the API work with these model IDs:

| Family | Model IDs |
| --- | --- |
| Fable | `claude-fable-5-2`, `claude-fable-5-1`, `claude-fable-5` |
| Mythos | `claude-mythos-5-2`, `claude-mythos-5-1`, `claude-mythos-5`, `claude-mythos-preview` |
| Opus | `claude-opus-5-6`, `claude-opus-5-5`, `claude-opus-5`, `claude-opus-4-8`, `claude-opus-4-7`, `claude-opus-4-6`, `claude-opus-4-5-20251101` |
| Sonnet | `claude-sonnet-5-6`, `claude-sonnet-5-5`, `claude-sonnet-5`, `claude-sonnet-4-6` |
| Haiku | `claude-haiku-5-5`, `claude-haiku-4-5-20251001` |

Skills run in the code execution environment, so the chosen model also needs to be listed in the code execution tool's API support section.

**4. No request exceeds the Skill limit.** The `container` parameter, where Skills are named, accepts up to 20 Skills per request. Code that assembles the list at run time should cap it at that number.

**5. The data retention terms are understood.** Agent Skills on the API is a stable feature. It is not eligible for zero data retention (ZDR), and Skill data is retained according to the standard policy.